**Chat**, when Claude's message box shows both **Chat** and **Cowork**, starts a conversation that has no **Permission mode** setting. In such a conversation, Claude follows the Google Calendar connector's **Tool permissions**. Those are found by going to claude.ai/customize/connectors/yours and selecting **Google Calendar**, where tools that make changes start at **Needs approval** and can be set to **Always allow** or **Blocked**.